**Seeing every step of the agent loop as a span**

To follow what a Claude Agent SDK agent did step by step in a tracing backend, you need its loop recorded as spans, the timed units that make up a trace. This capability is a beta feature, so do not count on today's span names and attributes staying fixed from one release to the next. With telemetry enabled and a trace exporter chosen, the variable that turns it on is `CLAUDE_CODE_ENHANCED_TELEMETRY_BETA`, set to `1`, as in this TypeScript configuration:

```typescript
const otelEnv = {
  CLAUDE_CODE_ENABLE_TELEMETRY: "1",
  CLAUDE_CODE_ENHANCED_TELEMETRY_BETA: "1",
  OTEL_TRACES_EXPORTER: "otlp",
  // ... OTLP transport configuration ...
};
```